**Q: Where does Nevis's CEO see Claude fitting in as the company gets bigger?**

Mark Swan, CEO and co-founder of the wealth management AI platform Nevis, expects Claude's role to grow. "As we scale, we expect Claude to power an increasing share of our platform, from meeting intelligence to agentic processes," he said in Anthropic's case study. He also described the goal for the company's agents: "We see Claude powering some of our most advanced AI agents, enabling fully autonomous operational pipelines that support thousands of financial advisors across the US." Both statements look ahead, so the fully autonomous pipelines and the reach of thousands of advisors are Swan's outlook for Nevis.